Why does an AI assistant handle one hard request well and then stumble on something that looks easy? Helen, a market analyst, has been guessing at the answer, and she swings between trusting everything and trusting nothing. She wants to understand how these systems work well enough to predict where they will help.

Claude Academy's course "AI capabilities and limitations" addresses this need. Its aim is an accurate mental model of what large language models can and cannot do. It covers five topics: next-token prediction, knowledge, working memory, steerability and context limits. The course consists of 13 lessons and 1 quiz and takes 3.5 hours. Helen can find it by title on Claude Academy's "All resources" page at academy.claude.com/all and use what it teaches to decide which parts of her analysis to hand to AI.